**Finding which thinking block failed a Claude API signature check**

*Long history, dozens of thinking blocks, one 400 about an invalid signature. Which block?*

The Claude API tells you at the very start of the error message, which gives the position of the first failing block:

```text
messages.{i}.content.{j}: Invalid `signature` in `thinking` block. The block is bound to a different conversation. Remove the block, or set `thinking.block_binding.prefix_mismatch_behavior` to "drop_block".
```

In that template, `{i}` locates the message in `messages` and `{j}` locates the block in that message's `content`. The error type is a 400 `invalid_request_error`. The rest of the text names the two ways forward: remove the block, or choose `"drop_block"`. Setting that `thinking.block_binding` option requires the `thinking-binding-controls-2026-08-01` beta header.